**I figured I'd ship one managed settings file to every remote machine with `host.name=$(hostname)` so Claude Code fills in each name. Will that work?**

It won't. Claude Code doesn't expand the value, so your backend would receive the literal characters `$(hostname)`. Each remote machine needs its name spelled out in its own managed settings file. Add `OTEL_RESOURCE_ATTRIBUTES` to the `env` block that turns telemetry on, in the file that the Claude Desktop SSH session reads. This one names the machine `build-7`:

```json
{
  "env": {
    "CLAUDE_CODE_ENABLE_TELEMETRY": "1",
    "OTEL_METRICS_EXPORTER": "otlp",
    "OTEL_LOGS_EXPORTER": "otlp",
    "OTEL_EXPORTER_OTLP_PROTOCOL": "grpc",
    "OTEL_EXPORTER_OTLP_ENDPOINT": "http://collector.example.com:4317",
    "OTEL_RESOURCE_ATTRIBUTES": "host.name=build-7"
  }
}
```